Priya has just started helping maintain the TypeScript repository of the Claude Agent SDK, and she plans to let a coding agent edit some automation files there. She wonders whether the project has written down any rules that such an agent should follow.

It has. The file `CLAUDE.md` in the GitHub repository anthropics/claude-agent-sdk-typescript describes itself as "Guidance for Claude Code and other coding agents working in this repository." Its content sits under one heading, "Security hardening for GitHub Actions." It covers the protections on workflow jobs that call Claude, the automated check that tests for them, how exemptions are recorded, and rules on workflow permissions and logs. Since the guidance addresses other coding agents as well as Claude Code, it applies to whichever agent Priya uses in that repository.